A quality engineer at a machining shop has traced a batch of bad parts back to incoming material and wants purchasing to start looking for another vendor. She needs to know how her finding travels from the investigation to the buyer's side.

In Anthropic's claude-for-manufacturing plugin, kept in the anthropics/claude-plugins-official GitHub repository, that trip is defined by the supplier-caused flag. It is a handoff contract, a file that fixes the shape one skill emits and another skill consumes. The `root-cause-capa` skill emits the flag, and the `supplier-quote-request` skill consumes it. This handoff belongs to Chain 5, titled "supplier-caused escape to alternate source", and the contract is at version 2. A payload states that version in a required field:

```yaml
contract_version: 2
site: Fairview
```